A platform engineer named Devraj is writing a cleanup tool. Each Friday it should cancel invitations to his company's Anthropic organization that nobody has acted on. He already has the IDs, but he is unsure which URL and HTTP verb perform the removal.

The answer is the Delete Invite endpoint of the Claude API, one of its beta organization endpoints. It deletes an invite that is still pending. The HTTP method is DELETE, and the full address is `https://api.anthropic.com/v1/organizations/invites/{invite_id}`, with the invite's own ID as the last segment. In curl, the verb is set with `-X DELETE`:

```bash
curl https://api.anthropic.com/v1/organizations/invites/$INVITE_ID \
    -X DELETE \
    -H 'anthropic-version: 2026-10-21' \
    -H "Authorization: Bearer $ANTHROPIC_API_KEY"
```

Devraj's tool loops over his list and makes one such call per invite ID.